How can a harness summarize old turns, either in the background or while keeping the recent tail verbatim, without that counting as an edit to history? It lets the server do the summarizing: the messages of a previously sent request become one signed `compaction` block, and thinking in the remaining turns stays valid. That route is on-demand compaction (beta `compact-2026-09-04`). Platforms offering it are the Claude API, Claude Platform on AWS, Google Cloud Vertex AI, Microsoft Foundry and Claude in Amazon Bedrock (`bedrock-mantle`), each with its own model list. On Amazon Bedrock, for instance, count Claude Fable 5.2, Claude Mythos 5.2 and Claude Mythos 5.1 as unsupported.